If a file disappears from a Windows Offline Files network folder while the agent runs a task in Claude Desktop on third-party (3P), its latest contents may still be in that folder under another name. The user looks there for a new, unfamiliarly named file and, after finding it, copies it to the name the lost file had. When nothing like that is visible, the next step is to open **View** in File Explorer and enable **Hidden items**.